Sub-Group Analyses, section 9.4.7 of the clinical-trial-protocol skill in Anthropic's life-sciences repository, explores whether the treatment effect is consistent across groups of participants. The skill describes this work as hypothesis-generating, not confirmatory. Its pre-specified subgroups are age (<65 years vs ≥65 years), sex, race/ethnicity, baseline disease severity, and disease-specific subgroups. Examples of the last category are biomarker status, disease stage and prior treatment.